When a working Zapier connection stops delivering, three causes are worth checking. A reached task limit can block calls without any sign, depending on how the owner's plan is set. A deprecated trigger or action version is usually announced only in Zapier's changelog, which the owner does not read. An app account that the owner disconnected inside Zapier takes down every call on that connection simultaneously. This list is from the "How this breaks" part of the build-connector skill's Zapier reference in Anthropic's Small Business plugin.